If a list command in the Anthropic CLI (`ant`) seems to disregard `--transform`, `-r` or `--max-items` and shows an interactive screen, check whether it ran at a terminal without `--format`. Under those conditions `ant` opens a TUI for list and retrieve commands, and for `stream` too on releases earlier than 2.17.0. That TUI is the `explore` format, and on lists and streams it pays no attention to those three flags. Adding `--format json` to the list command avoids it.